A developer about to enable logs for Claude in Microsoft Foundry may wonder whether doing so exposes content to Microsoft or Anthropic. Enabling logs grants those companies no access past what billing and service operation already require. The place where this logging is configured is the customer's Azure subscription, using Azure's logging services.